An operations manager at a publishing house hands long jobs to Cowork, the part of Claude Desktop for longer agentic work. She is signed in with the company's Enterprise account, yet a Claude Code rule that IT entered in the admin console has no effect on her tasks.

In a Cowork session running on her machine, Claude Code never fetches admin-console settings, even with a Team or Enterprise sign-in. It reads policy deployed to the machine instead, unless the Claude Desktop configuration sets `requireCoworkFullVmSandbox`. IT should therefore deploy the rule to her computer and check whether that option is set.

Remote Cowork sessions are different again: Claude Code there receives neither admin-console settings nor device-deployed policy. Two browser keys, `browserExternalPageTools` and `disableBrowserExternalNavigation`, still restrict Desktop's built-in browser in all these Cowork sessions, because Desktop reads them itself, separately from Claude Code.